**Q: Filing a ticket to get credentials for the Claude Tag API. Who should it go to, and what exactly do I ask for? The tool will edit channel settings.**

Address it to your organization's primary owner and request an Enterprise Admin API key. Since the tool makes changes, name two scopes: `read:claude_tag`, which is always needed, and `write:claude_tag`, which is added on top for modifications. A tool that never changes anything needs only the first.

Credentials aren't the whole requirement. The Claude Tag API, which manages Claude's Slack settings, is a beta limited to Claude Enterprise organizations, and each request has to carry `experimental-claude-tag-2026-10-21` in its beta header. The SDK and the `ant` CLI attach that value on their own; with any other client, you send it yourself.